The Claude Customer Support Agent README carries two warnings about credentials. First, the AWS Access Key ID and Secret Access Key are visible only once, during creation, so they must be saved securely at that moment and then pasted into the `.env.local` file. Second, keys should be kept secure and never shared publicly. The quickstart lives in Anthropic's anthropics/claude-quickstarts repository.